**I assumed interleaved thinking guarantees one round of reasoning per tool result. My test asserts that and it's flaky on Claude Opus 5.6. Why?**

The assertion is too strict. Interleaved thinking means Claude *can* reason after a tool result. It's part of adaptive thinking, so Claude itself determines when a result deserves more thought, and it often skips thinking when the next call is obvious. A Messages API response with no reasoning about the last result is therefore normal, and your test should allow for it.

If Claude Opus 5.6 moves on faster than you'd like, raise the effort setting or add a line like this to the system prompt:

```text
After each tool result, reflect on what it shows and plan your next step before you act.
```